Two rows of a slide table are meant to stand out, and both use bold text. A total or summary row is set apart by a heavier border along its top and by its own background shading. The header row takes the template's brand color as its shaded background, with text in a contrasting color. Lightly shading every other row helps readability but is optional. This styling comes from the table guidelines of the Pitch Agent's pitch-deck skill in the anthropics/financial-services repository.